**Q: What gets appended to `messages` at each step of an async tool exchange? A concrete timeline would help me more than definitions.**

Take a coding agent on the Claude Messages API, using `claude-opus-5-6`, with a `run_tests` tool that takes 4 minutes and the wait tool declared. The exchange takes three requests.

Request 1 adds the user's task, and Claude calls `run_tests`. Request 2 goes out right away and adds a result for `run_tests` with `status: "running"`; Claude says that the tests are running and calls `wait`. Request 3 goes out 4 minutes later, when the tests finish. It adds a result for `wait` and a second result for `run_tests` with the outcome, and Claude reports which test failed.

No request is open between requests 2 and 3. After request 2, Claude may instead call other tools or end its turn.